"Your organization's Claude settings have changed. Restart to apply them." is the message a user sees in Claude Desktop after signing in with a work email address during onboarding. The right response is **Restart**, or **Switch and restart** if that button appears for a member of another Claude organization. The app may then ask for a sign-in to the inference provider or gateway. This sequence is how users join a Claude Desktop 3P deployment run through the Enterprise Admin Console, and a trial on a test device should come before it is sent out.